**The latency cookbook's final results list Haiku 5.5 at medium and high effort but not low. Was that an oversight?**

It was deliberate. The Claude latency optimization cookbook (November 2, 2026) required a setting to get 95% of tasks right. Haiku 5.5 at low effort scored 90.4% on the baseline agent loop, and the authors judged that too far below the bar for a loop change, meaning prefetch or bigger pages, to close the gap.

The final multivariate test therefore included Haiku 5.5 only at medium and high effort, alongside Sonnet 5.5 at every effort and Opus 5.5 with fast mode at every effort. Crossing those eight model settings with the two loop changes gave 32 settings in total.